**Q: I wrapped my calls in try/except to catch the case where Fable 5 and every fallback model refuse. The except branch never runs. Why?**

The Anthropic SDK refusal-fallback middleware (`BetaRefusalFallbackMiddleware` in Python) does not raise in that situation. When a turn ends with `stop_reason: "refusal"`, for example after a Claude Fable 5 classifier block, the middleware retries it on the next model in your fallback list, such as Claude Opus 4.8. If that model also refuses, it continues down the chain. If every entry refuses, it surfaces the original refusal rather than raising an error. Detect total refusal by checking whether the returned message's `stop_reason` equals `"refusal"`, not by catching an exception.